**Fable or Mythos on Claude Managed Agents: possible?**

Yes, both families are supported alongside Opus, Sonnet and Haiku. Claude Managed Agents, which is in beta, supports three Fable models: `claude-fable-5-2`, `claude-fable-5-1` and `claude-fable-5`. It supports four Mythos models: `claude-mythos-5-2`, `claude-mythos-5-1`, `claude-mythos-5` and `claude-mythos-preview`.

The model is part of the agent definition, so in Python you name it when creating the agent:

```python
agent = client.beta.agents.create(
    name="Task Runner",
    model="claude-fable-5-2",
    tools=[{"type": "agent_toolset_20260401"}],
)
```

Put any other ID from the two lists in `model` to use that one instead.